**`scan_pending` versus `scan_failed`**

`scan_pending` and `scan_failed` are two refusals the Claude Enterprise Plugins API gives when content scanning is on and you ask to serve a plugin version.

- `409 scan_pending`: the version's `content_scan` has `status` `processing`.
- `400 scan_failed`: `status` is `completed` with `assessment` `fail` or `unknown`, or `status` is `errored` with any `reason` except `scan_unavailable`.

If a version in one of these states is the served version, the scan withholds the plugin from members, and an earlier version does not take its place.